If Claude Code's Explore agent, Plan agent, or an `omitClaudeMd` subagent must follow an instruction like "ignore the `vendor/` directory," repeat that instruction in the prompt you write when asking Claude to delegate. Only rules the subagent itself has to obey need this treatment. The rest can stay where they are, because the main conversation reads the returned results while still holding your CLAUDE.md.